**I'm new to all this and saw a company called A.Team in the list of Claude partners. What's their pitch?**

A.Team is one of the Select-tier service partners on the Claude Marketplace, the claude.com directory of certified experts who help organizations roll out Claude. Its listing says it builds intelligence systems with three traits. The systems embed into the workflows a customer already has, they learn from the decisions that customer makes, and they "get smarter with every business cycle." These are A.Team's own descriptions of its work.